# The `customHeadersHelper` script

The `customHeadersHelper` script is an executable that you install on each developer machine so Claude Code (v2.1.341 or later) can send an extra header to a proxy in front of a Claude apps gateway. It prints the header as JSON. This example, saved as `/usr/local/bin/gateway-headers.sh`, emits an `X-Workspace-Token` header:

```bash
#!/bin/sh
token=$(get-workspace-token) || exit 1
printf '{"X-Workspace-Token": "%s"}\n' "$token"
```

`get-workspace-token` is a placeholder for whichever command issues your token.